Step one of stopping a Claude Tag plugin in Slack is taking it out of any list that your pipeline sends, which prevents it from being added back. After that, use the Claude Tag API (beta, Claude Enterprise only) to list your Bundles, the objects that load plugins into Claude's sessions, and read the plugins of each. Remove the plugin from the Bundles that hold it. A session that was already running might keep it.